Users of a tax preparation helper often need a few minutes to dig out a receipt. The developer's worker releases the conversation after 60 seconds of quiet, and she wants it to wait five minutes.

In Claude Managed Agents (beta), `EnvironmentWorker` is the SDK helper that runs an agent's tools in a self-hosted sandbox. One option controls how long it waits on an idle session before finishing with it. The name and the way of writing the value differ by language:

| SDK | Option | Five minutes | No limit |
| --- | --- | --- | --- |
| Python | `max_idle` | `300` | `None` |
| TypeScript | `maxIdleMs` | `300_000` | `0` |
| Go | `MaxIdle` | `anthropic.Ptr(5 * time.Minute)` | `new(time.Duration)` |

Time that a session spends idle with a `requires_action` stop reason is not counted toward the limit. Her worker is in TypeScript, so she sets `maxIdleMs` to `300_000`.